Not every Claude Code command can be issued from a phone. Some do work from the Claude mobile app, with behavior that can differ, and the limitations of Remote Control (the feature that drives a session on your computer from the app) list which ones. Others don't work from the iOS or Android app at all. These are the local-only commands, a group that includes `/resume`.